**Tool grants and tool blocks in Claude Code skills**

A skill in Claude Code is a `SKILL.md` file: YAML frontmatter followed by instructions. Two frontmatter fields change how Claude's tool calls are handled after the skill is invoked.

The first, `allowed-tools`, pre-approves tools. Once you or Claude invoke the skill, Claude may use the listed tools without an approval prompt. This skill lists three Bash patterns, separated by spaces, so those git commands run without per-use approval whenever you invoke it:

```yaml
---
name: commit
description: Stage and commit the current changes
disable-model-invocation: true
allowed-tools: Bash(git add *) Bash(git commit *) Bash(git status *)
---
```

The list removes prompts but does not confine Claude. A tool missing from the list remains callable under your permission settings. Listing is also no guarantee that a command runs: in auto mode, the classifier can block a Bash or PowerShell command even though `allowed-tools` names it.

The grant is short-lived. In the main conversation it clears when you send a message after the invoking turn has ended. Approval for an entire session comes from allow rules in your permission settings.

The second field, `disallowed-tools`, blocks the tools it lists while the skill is active. Its reach depends on `context: fork`, the setting that runs a skill in a forked subagent. Without it, the block covers calls Claude makes after the invocation, through the end of that turn. With it, the block covers the forked subagent's calls. Deny rules in permission settings block tools across every skill and prompt.